**I freelance, and I've just finished adding prompt caching to a client's Claude API integration. I wrote a quick test script along the way and was about to delete it. Is there any reason to keep it?**

Hand it over together with the caching change. A cache probe (a scratch script that sends one representative request twice, byte-identical, and prints the usage of both) lets your client run the before/after comparison themselves: once on the old code, once on the new. They can read `input_tokens`, `cache_creation_input_tokens`, `cache_read_input_tokens` and `output_tokens` directly, and the script exits non-zero if the second request's `cache_read_input_tokens` is zero. Tell them that running it spends real tokens and may execute the project's tools, so tools that mutate state call for a scratch environment.